**What went wrong when Cyera tried Claude Code with non-technical staff?**

The obstacle was education, according to Joe Tustin, Principal Technologist for Applied AI at the AI security company Cyera. When he started bringing Claude Code from R&D over to non-R&D employees, the question became how to get non-technical people into the terminal. He saw them learn where they were in a file directory, but they were scared to run commands and scared to connect to Snowflake through an API, because all of it was new to them. Tustin concluded that a toolbox has to meet users where they are so that it feels intuitive.